Before freeing a certificate slot on an MCP tunnel in Claude Enterprise, confirm that no install uses the certificate authority (CA) you plan to revoke, because requests on such an install fail at once and keep failing until an Owner re-adds the CA or you replace it. After an Owner and you revoke an unused one, rerun setup; if the failed install was removed, add its cluster or host again. Finish with a tool call through the tunnel. This procedure resolves `maximum of 2 non-archived certificates` in the setup log.